**What actually goes wrong if I set a task budget too low? I assumed Claude would just work faster.**

The outcome can resemble a refusal. Task budgets (beta on the Messages API, header `task-budgets-2026-03-13`) show Claude a running countdown of tokens left for the agentic loop. When a supported model such as Claude Opus 5.6 receives a budget that is clearly insufficient for the request, for example 20,000 tokens for a multihour agentic coding task, it might react in one of three ways:

- It might decline to attempt the task at all.
- It might cut the scope down aggressively.
- It might stop early and return a partial result.

Each is an alternative to starting work it cannot complete. Size the budget against your actual task-length distribution.